**Q: For budgeting, I'm assuming that dividing a task among several agents uses about the same number of tokens as one agent doing all of it. Same work, same total. Fair?**

No, the total is typically much higher. In Anthropic's testing, reported in its January 23, 2026 article "Building multi-agent systems: When and how to use them," multi-agent implementations typically used 3-10x more tokens than single-agent approaches for equivalent tasks. Anthropic traces the overhead to three causes. Context is duplicated across agents, since each one runs in a separate conversation context. Agents send coordination messages to one another. Results also have to be summarized for handoffs. The 3-10x range is what Anthropic typically saw in its own tests, comparing the two approaches on equivalent tasks.